**Shielding an organization's own plugins from user hooks**

What an organization's plugin logs, reads from the environment, writes to it or compiles as WebAssembly stays beyond the hooks of plugins a person installs in Claude Code. Those hooks cannot alter or drop its log lines and variable writes, supply the answer to its reads, or see or swap its WebAssembly. The protection holds for plugins in `prepend` or `append`, whose `ui.log`, `env.set`, `env.get` and `wasm.compile` events skip the user tier. Other callers are let through, except when `env.set` targets a pinned variable. The built-in sec-default mod routes these events.